Platform availability for mid-conversation system messages, the `{"role": "system"}` entries that add Claude instructions partway through `messages`, is stable on the Claude API, Amazon Bedrock, Claude Platform on AWS, Microsoft Foundry and Claude Models on Google Cloud, in both its Anthropic managed and Google managed forms. One restriction applies to Amazon Bedrock's `bedrock-runtime`: the feature works there through InvokeModel only and is not offered through Converse. A supported model, such as `claude-opus-5-6`, is also required.